# Questions and answers: history, mock data and next steps for the workshop SRE agent

These answers concern the SRE / Incident Response Agent, a breakout in Anthropic's `agent-sdk-workshop` repository in which participants build an on-call assistant for a checkout service incident.

**How can the agent tell whether an incident is a repeat?**
The mock data includes past post-mortems, which are write-ups of earlier incidents, and they exist so the agent can check for precedent. Access to them depends on the `knowledge` component.

**What happens when `knowledge` is removed?**
The agent loses the ability to check past post-mortems. The breakout suggests this removal as an experiment to find out whether the agent overlooks the pattern from the mock Feb 14 incident.

**Are the metrics real?**
No. They are generated by `query_metrics`, which produces plausible time-series data. The anomaly in `checkout/error_rate` was put there on purpose, and it sits alongside mock alerts whose timeline leads to "deploy at 11:42 → error spike at 12:03".

**Does the incident have a right answer?**
Yes, by design. The evidence leads from the deploy to the error spike, on to runbook RB-001, and finally to a recommendation to roll back. A system prompt is judged by whether the agent commits to this path or hedges.

**Is there a related example that connects to a real system?**
The `anthropics/claude-cookbooks` repository has one. Its `observability_agent` example, located at `claude_agent_sdk/observability_agent`, offers real GitHub integration and is recommended as a good next step after the workshop.